**Giving an agent a view of CI/CD failures**

Monitoring workflows, analyzing CI/CD failures and producing actionable insights for production systems all require an agent to have access to the platform where that activity happens. In the Claude Cookbook's Observability Agent notebook, published September 12, 2025, one connection supplied that access and brought over 100 GitHub-specific tools to an agent written in Python with `claude_agent_sdk`. The connection uses the Model Context Protocol (MCP), an open-source standard for AI-tool integrations, and the component being connected is the GitHub MCP server.